An application that needs Opus 5.5 but wants its responses generated more quickly can pay double the standard price for higher output speed on the Claude API. In return, output tokens per second (OTPS) rise by a factor of up to 2.5, which is a ceiling and not a fixed multiplier. The speedup comes from a faster inference configuration serving the same model. This option is named fast mode.